A TLS-terminating load balancer or ingress belongs in front of the `cma-server` Service of self-hosted Claude Managed Agents on Kubernetes before any client outside the cluster connects. The server itself speaks plain HTTP on port 8400, and your applications' requests carry the server API key. Configure the front end to pass request paths and headers through unchanged and to deliver responses unbuffered. It must never cache a response, and it must never resend a `POST` that a server already accepted.